**The reusable pattern behind a new Agent Skill**

The reusable pattern is the context from a finished task that would also help with similar future tasks, and it supplies the content of a new Agent Skill. To find it, complete a task with Claude A (the Claude instance that helps author the Skill) through normal prompting, with no Skill. Notice which information you provide repeatedly. For a BigQuery analysis, the pattern might include table names, field definitions, common query patterns and filtering rules such as "always exclude test accounts". Then ask Claude A to create a Skill that captures the pattern.